# Decision guide: how enterprise customers authenticate to your Claude connector

Developers of remote MCP servers for Claude don't need to create a separate OAuth application for each enterprise customer. Three arrangements cover how a customer's users connect.

**Is it an ordinary enterprise customer with no special arrangement?** Use your shared OAuth application. Unless your listing asks for credentials at connection time, enterprise customers connect through the same application as everyone else. To limit what a given user can reach, rely on your service's own per-user permissions. A per-tenant OAuth app isn't the tool for that scoping.

**Does the organization want its users connected without a consent screen?** That is auto-connect, covered by Enterprise Managed Auth. An identity assertion takes the place of the interactive OAuth consent step. The assertion is signed either by the organization's identity provider or by Claude, and your authorization server needs to support accepting it.

**Will the customer bring its own OAuth client?** This happens in two cases:

* Your listing asks for credentials entered at connection time. Each customer then supplies its own OAuth client.
* An administrator adds your server as a custom connector, meaning by URL, and can enter an OAuth client there.

| Situation | Approach |
| - | - |
| Default | Shared OAuth application, with per-user permissions in your service |
| No interactive consent step | Auto-connect with an identity assertion |
| Listing asks for credentials at connection time | Each customer supplies an OAuth client |
| Administrator adds a custom connector | Administrator can enter an OAuth client |